While closing the month's books, Hana, the bookkeeper for a small design studio, finds two kinds of Claude charges. One is the owner's subscription. The other relates to a tool that a contractor built for the studio's website. She suspects a double charge and is about to dispute one of them.

The two charges pay for different things. A paid Claude subscription enhances the chat experience, meaning the owner's conversations with Claude on the web, desktop, and mobile. The website tool reaches Claude models through the Claude API, using an API key from the Claude Console, Anthropic's developer platform. The Claude API is billed separately from the subscription.

Hana can therefore record them as two distinct items. It is also worth checking which plan the owner has, since Claude Max, Ultra, and Team plans include monthly credits for the Claude API.